**Troubleshooting: the usage limit warning is still showing, but usage credits are on**

*Applies to:* individual subscribers on Claude Pro, Max, or Ultra who have enabled usage credits. Usage credits are purchased funds that let you keep using Claude at standard API rates after your plan's included usage runs out.

**Symptom.** A notification says you're close to your usage limit and stays on screen as you reach that limit. It seems as though Claude has stopped you, even though usage credits are enabled.

**Why it happens.** Claude gives advance warning before any switch to usage credits. The notification appears as you near your session limit, which resets every five hours, or one of your weekly limits. Verified Ultra accounts have no five-hour limit, and Max and Ultra plans also have a separate weekly limit for Fable. The warning can still be visible at the moment your usage moves over to credits, so it can be mistaken for a cutoff.

**What to do.**

1. Send your next request. With usage credits enabled and funds available, it goes through on credits.
2. Look at the notification again. After that request succeeds, its text changes to "Now using credits."
3. If the request doesn't go through, open Settings > Usage and confirm that the Usage credits toggle is on.
4. Check your balance and your monthly spend limit. Usage on credits continues only until you reach the monthly spend limit, or until the balance runs out with auto-reload off.

Requests made on usage credits are charged separately from the subscription and appear as additional charges on your bill. Your session and weekly limits keep resetting on their usual schedule.